**Status 429 when retesting a telemetry destination**

A 429 response after testing the same telemetry destination twice in quick succession can come from sending the requests too close together. The Claude API asks for 10 seconds between tests of a single destination, and a request inside that window may get status 429. Leaving the full 10-second gap before repeating the Test a Telemetry Destination call (the POST to the destination's `/test` path) respects this rule.